**Hook events for tool calls and permissions in the TypeScript Agent SDK**

A developer hooking into tool activity with the TypeScript Agent SDK has four tool events and two permission events to choose from. On the tool side, the names are `PreToolUse`, `PostToolUse`, `PostToolUseFailure` and `PostToolBatch`. On the permission side, they are `PermissionRequest` and `PermissionDenied`. All six are string literals in the SDK's list of available hook events, the type called `HookEvent`.

```typescript
const toolEvents: HookEvent[] = ["PreToolUse", "PostToolUse", "PostToolUseFailure", "PostToolBatch"];
const permissionEvents: HookEvent[] = ["PermissionRequest", "PermissionDenied"];
```